**Marketplaces, contract pricing and stores without checkout**

A business lacking its own checkout has a choice with the Claude shopping agent: disable the cart, or pass it on to a quote, a purchase order or a hosted checkout URL. One with account or contract pricing quotes whatever price applies to the account in the session. A marketplace treats seller as a dimension of search, with the merchant agent working on behalf of the session's named operator. All three cases fit the same backend interface defined in Anthropic's commerce-agents repository.